A backend developer, Oskar, has been asked to support an iOS colleague who is embedding Zoom meetings. Some users will join as guests and some will start sessions as hosts. He wants to know everything that has to be in place before the first test.

The Meeting SDK iOS preflight runbook, from the partner-built Zoom plugin for Claude, lists the required credentials in its second check. The app needs its Meeting SDK app credentials, meaning the Client ID and Secret. It needs a Meeting SDK signature/JWT, which the runbook describes as backend-generated, so that piece falls to Oskar's server. It also needs the meeting identifiers: `meetingNumber` and the password.

One more item is conditional. A ZAK is listed for host start flows when needed, so Oskar should plan for it in the flow where a user starts the meeting as host.